**`options.pathToClaudeCodeExecutable` in spawn failure messages (Claude Agent SDK for TypeScript)**

`options.pathToClaudeCodeExecutable` is the option that the Claude Agent SDK for TypeScript suggests when a native binary exists but fails to spawn. Version 0.3.178 introduced the suggestion. From that release, the failure message also explained the likely cause, a libc mismatch in which a musl binary is on a glibc host.